The binder-gauntlet back-tests, published in Anthropic's anthropics/life-sciences repository, found that the reference proteins split by computed isoelectric point (pI). Nine of the ten antibody-derived references were basic, with pI 7.9–9.2; brolucizumab, at 4.9, was the exception. Anakinra, ecallantide, desirudin and every de novo or scaffold reference were acidic, with pI 4.04–6.75. The page says a panel of helical de novo designs will usually sit with the acidic group.